Priya runs developer relations for a small hosting company and is preparing a talk on how the Model Context Protocol (MCP) carries messages between local and remote deployments. She wants to credit the people who work on that area, and she has been guessing names from commit histories.

The group she means is the MCP Transports Working Group, which evolves MCP transport bindings: framing, delivery, connection lifecycle and related behavior. Its current members appear in a membership roster kept in the group's GitHub repository, `modelcontextprotocol/transports-wg`. Priya opens `GOVERNANCE.md` on the `main` branch and reads the Members section, at https://github.com/modelcontextprotocol/transports-wg/blob/main/GOVERNANCE.md#members. That roster is the place the group's charter points to for current members, so she can replace her guessed list with it.